**If we already use server-managed settings, won't Claude Code ignore `forceRemoteSettingsRefresh` in our MDM profile?**

No. Claude Code normally reads most keys from a single managed source, but `forceRemoteSettingsRefresh` is an exception. This flag makes the CLI wait for a fresh settings fetch and exit on failure, and it is honored when any admin-controlled managed source sets it, even with a cached server-managed payload present.

Putting it in MDM is worthwhile. A value delivered by the server (from the Team or Enterprise console) is read from the cached settings. Setting the key in an MDM profile or the system `managed-settings.json` too enforces fail-closed behavior on first launch, before any server payload has arrived, and keeps it active without relying on the cached copy.